App Attest on Claude Platform depends on a workspace's Anthropic Human Review setting. It doesn't work in a workspace where Anthropic Human Review is off. That setting determines whether a small, specialized team at Anthropic can review what automated safety monitoring finds in prompts and responses, and it is on by default for new workspaces that use Anthropic-managed storage.